**IT and our GC will grill me before any Cowork rollout. Does Anthropic's legal webinar touch that?**

It does. Anthropic says its on-demand webinar "Claude for Legal teams" gives practical answers on security and on data privacy. It also addresses the rollout questions that Anthropic expects a legal organization's IT team and its GC, meaning general counsel, to raise about Claude Cowork. The webinar's description adds that the presenters take questions on what actually rolling Cowork out looks like. That material sits alongside a hands-on demo of Cowork working through real legal documents and a discussion of where Cowork fits in a legal workflow.